**Reporting by a tag that members put on chats and sessions**

When cost codes are set on chats and sessions, a report has to ask for those tags explicitly. The Usage and Cost Analytics API on Claude Platform (beta, `analytics-usage-cost-2026-08-24`) does this with one substitution: write `claude_apps` where a project tag request has `claude_project`. Filtering on one code looks like this:

```text
tags[claude_apps][cost_code][]=CC-4410
```

Both `cost_code` and `CC-4410` end up in the URL, so request logs can record them. Grouping with `tags.claude_apps[cost_code]` and reading the wanted rows keeps the value out of the URL, though the key still appears there.